The administrator at a staffing agency has spent months setting up who can do what in the company's Salesforce system. Recruiters now ask to reach customer records from their conversations with Claude, and he wonders whether his setup would still count.

The Salesforce MCP Server, the Salesforce connector offered in the Claude marketplace, addresses this question in its listing. According to that listing, teams can securely access Customer 360 data and Salesforce capabilities without leaving the chat, "all while honoring Salesforce security, permissions, and governance." By the listing's account, then, the recruiters could work with Salesforce data inside the chat, and the security, permissions and governance that the administrator maintains in Salesforce would be honored. The connector is added through the "Add to Claude" link on its marketplace page on claude.com.